Before committing cluster time to a new binder design workflow, a research computing manager asks how well proven it is on shared infrastructure like his.

The cluster README for Binder Gauntlet, the miniprotein binder design plugin in Anthropic's anthropics/life-sciences repository, states the status of its cluster option, Route B, at the top: "written down, not yet run on a customer's cluster." The README separates what has been exercised from what has not. The design loop has been run many times on single data-centre GPUs, which the guide calls Route A. The untested part is pushing each step through a cluster scheduler from a Claude Code session. The manager should therefore plan for local adjustment in three places that the README names: node selection, storage and the container image.